**`-f s16le -ar 32000 -ac 1` for Zoom raw audio**

`-f s16le -ar 32000 -ac 1` is the flag set that the Zoom plugin's Linux Meeting SDK guide gives ffplay and ffmpeg for raw PCM audio. `-f s16le` means signed 16-bit little-endian PCM. `-ar 32000` is the sample rate, since the guide says Zoom uses 32kHz. `-ac 1` selects mono, and `-ac 2` is the setting for stereo. The same flags serve for playback and for conversion to WAV.

```bash
ffplay -f s16le -ar 32000 -ac 1 audio.pcm
ffmpeg -f s16le -ar 32000 -ac 1 -i audio.pcm output.wav
```